**Claude apps gateway architecture**

Claude apps gateway runs inside the organization's infrastructure. Claude Code clients and Claude Desktop connect to it over HTTPS, presenting bearer tokens. From there the gateway talks to four other systems: it signs users in against the organization's identity provider (IdP), stores auth state in PostgreSQL, relays telemetry to the organization's OpenTelemetry Protocol (OTLP) collector, and forwards inference to the upstream model provider, such as Amazon Bedrock or Microsoft Foundry.